One in-memory browser instance per process is a typical example of process-lifetime state in a stdio Model Context Protocol (MCP) server. That design keeps working with a stdio client that spawns one process, because the process lifetime still exists and stdio never carried `Mcp-Session-Id`. Continuing to work does not make it recommended. Servers like this SHOULD move to explicit handles (identifiers returned by a tool and supplied as arguments afterwards) and SHOULD NOT depend on the process for state, according to SEP-2567, the sessionless MCP proposal created on 2026-03-11.